A print shop's supplier publishes an OpenAPI spec, and the shop's developer wants Claude to fill in its "paper order" object from customer messages. The definition looks ready to paste:

```json
{
  "type": "object",
  "properties": {"stock": {"type": "string", "nullable": true}},
  "required": ["stock"]
}
```

It needs work first. Structured outputs, the Claude API feature that holds Claude's response to a JSON schema, call for three edits to a raw schema:

1. Set `additionalProperties` to `false` on every object, nested ones included.
2. Delete unsupported features, since these make the API return a 400 error.
3. Drop keywords that JSON Schema doesn't define. OpenAPI's `nullable` is one of them.

After the edits, the order object reads:

```json
{
  "type": "object",
  "properties": {"stock": {"type": "string"}},
  "required": ["stock"],
  "additionalProperties": false
}
```

The cleaned version goes in the `schema` field of `output_config.format`.